The Building Effective Agents Cookbook is the reference implementation for the blog post "Building Effective Agents" by Erik Schluntz and Barry Zhang, published at anthropic.com/research/building-effective-agents. It sits in the `patterns/agents` directory of the `anthropics/claude-cookbooks` repository on GitHub. Its contents are example implementations, kept minimal, of common agent workflows that the post discusses.